Treating each `user` message in a cloud session as something a human typed can be wrong, since some of those messages don't come from a person. Assuming the transcript shows all the messages Claude received is also wrong, because some are left out. Both limits apply to remote session transcripts, the ones Anthropic's Compliance API returns from its remote session endpoints for sessions that run in the cloud.